`sql-queries`, `data-exploration` and `data-visualization` are three of the skills in Anthropic's Data Analyst plugin (anthropics/knowledge-work-plugins). The `sql-queries` skill covers SQL best practices across dialects, common patterns and performance optimization. The `data-exploration` skill covers data profiling, quality assessment and pattern discovery. The `data-visualization` skill covers chart selection, Python visualization code patterns and design principles.